An upgraded project can be listed under two IDs in Claude Platform's Usage and Cost Analytics API. Reports by project and project tag (beta, header `analytics-usage-cost-2026-08-24`) may show it under an ID that begins with `claude_proj_` and also under an ID that begins with `chan_`. Seeing one project in more than one row this way is expected. Of the reasons for repeated project rows, the upgrade is the one where the IDs differ.